Two AWS routes, two Google Cloud routes and Anthropic's own API support putting customers' safety data in a bucket that you or they hold. They are Amazon Bedrock (bedrock-runtime), Claude Platform on AWS, Claude Models on Google Cloud (Google managed), Claude Models on Google Cloud (Anthropic managed) and the Claude API. Availability is beta on all five and comes under your agreement with Anthropic, such as the Commercial Terms of Service and the Service Specific Terms. The capability is offering Enterprise Frontier Safeguards (EFS) to your customers.